A gardening advice app prints Claude Opus 5.6's reply as it arrives. A user asks about mixing pest treatments, reads three sentences, and then the reply stops. The fragment stays on screen and looks like finished advice.

On Claude Platform this is a streaming refusal. Safety classifiers check a response while it streams, and they can stop it for a possible policy violation. Since the check runs during the stream, the stop sometimes comes after the app has already shown part of the text.

Cleaning up is the stream handler's job. With the Messages API, the handler checks whether the stream ended with `stop_reason` `"refusal"`. If it did, the handler discards the partial text, puts a message in its place, and removes the declined turn from the conversation history. This behavior is always on for the Messages API.